**Worked example: one client meeting on the Nevis platform**

Consider an advisor whose firm uses Nevis, the wealth management platform that selected Claude Opus 4.5 and Claude Haiku 4.5. A client meeting has just ended. Without automation, the advisor now faces note-taking, CRM (customer relationship management) entries and a follow-up email. Such chores, along with pulling data between siloed, outdated systems, are why advisors are estimated to spend up to 80% of their time on administration, according to Anthropic's Nevis case study.

Three Claude-powered workflows cover the follow-up.

**The record.** AI Meeting Agents create the transcript, correct speech-to-text errors and generate a client meeting summary and notes. When it chose these models, Nevis found that Claude could take an entire transcript in a single request, while the other models it evaluated needed the text chunked (split into pieces), which was error-prone.

**The to-do list.** Smart Tasks automatically creates complete task items, each with a title, subtasks, a description and an assignee.

**The recap.** Smart Emails drafts a context-aware message that draws on meeting history and adapts to the advisor's own writing style.

A financial advisor at United Capital described the effect: "Wrapping up a meeting at 7pm used to mean I'd not be home before 8pm, as my wife will testify. Now, I can close my laptop and know that Nevis has my back: all my notes are there, my to-do list is up to date and there's a recap email ready for me to review and send to my client."

Nevis expects the average advisor on its platform to save more than five hours per week. Over time, it expects this to let advisors double their clients from 100 to more than 200 while maintaining service levels.